Iterative improvement is the last step in fine-tuning Claude for legal summarization, and it reflects the fact that fine-tuning is not a one-time process. Fine-tuning, currently available only through Amazon Bedrock, retrains Claude on a custom dataset. As Claude continues to generate summaries, you can add new examples where it has underperformed and so refine its capabilities further. Over time, this continuous feedback loop results in a model that is highly specialized for your legal summarization tasks.